**`oidc.scope_on_refresh` in the Claude apps gateway**

`oidc.scope_on_refresh` is a Claude apps gateway option that was added in Claude Code 2.1.260 (September 3, 2026). It was introduced for one kind of identity provider (IdP): those that return an id_token on refresh only when they are asked for `openid` again.

```
oidc.scope_on_refresh
```